**`--relogin` in the MCP Inspector**

`--relogin` tells the MCP Inspector, a tool for testing Model Context Protocol (MCP) servers, to discard the tokens and client details it has stored. The Inspector keeps both between runs, so a test of an OAuth-protected server can continue to fail after you have corrected the authorization configuration. Add the flag to the Inspector command when that happens.